Limiting Claude Code to an approved set of MCP servers takes both a list and a lock. Without an `allowedMcpServers` list from a managed source or from parent settings (managed settings supplied by an app that launches Claude Code), the lock blocks nothing; that rule needs v2.1.273 or later. If several admin sources define the list, the one ranked highest (remote settings, then MDM policy, then managed settings files) supplies it while locked. The lock itself can be switched on from any of those admin sources by setting `allowManagedMcpServersOnly` to `true`.